**Spend limit precedence in Claude Enterprise**

Spend limit precedence decides which limit governs a member of a usage-based Claude Enterprise organization when several are set. An individual limit, set for one member, always overrides a group limit, which is the per-user monthly limit assigned to a group. The override holds regardless of which of the two is higher. Above both, the org-wide limit remains the hard ceiling.